Recording what a run taught and consulting it later is something Claude Fable 5 makes good use of: it performs particularly well when able to do both. The requirement is modest, just somewhere to write notes, even a single Markdown file. Where earlier sessions exist, the model can be asked to reflect on them, have subagents pick out core themes and lessons, save the results in a named location, and reference that location from then on. The resulting store of notes is called a memory system.